**Options for narrowing where web fetch can go**

*Which settings on Claude's web fetch tool limit the URLs? Short version, please.*

Three optional parameters do it. `allowed_domains` confines fetches to the listed domains. `blocked_domains` names domains that are never fetched, for example `["private.example.com"]`, and it cannot be combined with `allowed_domains`. `url_sources` works on where a URL came from: setting `client_tool_results` to `{"type": "none"}` excludes URLs that appear only in results from client-side tools, the ones your application runs. A Messages API definition with an allowlist and the source restriction looks like this:

```json
{
  "type": "web_fetch_20250910",
  "name": "web_fetch",
  "allowed_domains": ["example.com", "docs.example.com"],
  "url_sources": {
    "client_tool_results": { "type": "none" }
  }
}
```

To use a blocklist, replace `allowed_domains` with `blocked_domains`.